A subtle background tint, a drop shadow or an icon are the suggested ways to distinguish a card on a slide, and an edge stripe is not among them. Full-width bars at the top or bottom, a vertical stripe along the slide's side, a thin accent on one edge of a content block and a rectangle bordered on only one side are all ruled out, on the grounds that they "read as AI-generated filler." Claude gets this instruction from the `pptx` skill in Anthropic's anthropics/skills GitHub repository.